A technical writer is drafting an internal guide for colleagues who will use Claude with regulated software lifecycle data, and he wants the guide to state exactly which tools come with the marketplace entry they plan to add. Guessing at names would make the guide wrong, so he copies them from the Ketryx listing in the Claude marketplace on claude.com.

Under the heading "Tools," that listing names nine:

- `find_projects`
- `find_versions`
- `get_kql_filter_context`
- `list_configuration_items`
- `resolve_references`
- `get_item_records`
- `get_items_change_history`
- `hybrid_search_items`
- `get_project_settings`

Two of the names begin with `find_` and four begin with `get_`. The other three are `list_configuration_items`, `resolve_references` and `hybrid_search_items`. He takes care with the singular in `get_item_records` and the plural in `get_items_change_history`. His guide pairs the nine identifiers with Ketryx's marketplace description, "Search and explore regulated software lifecycle data."